`ant auth login --profile admin --scope org:admin --base-url https://api.anthropic.com` has a side effect: `admin` becomes the `ant` CLI's active profile. Before running it, note which profile `ant profile list` marks with `*`. Managed Agents resources in the beta Anthropic Terraform provider (`anthropics/anthropic`) need a workspace credential on the Claude API, so switch back afterwards:

```bash
ant profile activate <profile>
```

Use the noted profile, or another workspace login if no profile or `admin` was marked. Where no workspace login exists, run `ant auth login --profile default`.